**How to inspect an existing eval runner before `/claude-api hillclimb`**

The `/claude-api hillclimb` flow improves a Claude-powered app by repeatedly changing it and re-running a fixed eval. These steps establish whether the eval's runner, the program that executes the cases and records results, is ready for that job.

1. **Get the command and the output location.** The eval has to be a script you can launch from the command line, one that sends a fixed set of prompts through the app and prints a score. Find out where it writes its per-case results.

2. **Search before you build.** Look through the codebase for a runner or wrapper for this eval that already saves the required per-case fields. Write something new only after that search comes up empty.

3. **Run it once.** A single run confirms that the eval works and shows the shape of its output. If a recent results file is handy, you can work from that instead.

4. **Check the per-case fields.** Every case needs four things on record: the full transcript, `model`, `usage` (the input, output and cache token counts) and the grade dict, meaning the grader's result for that case. An aggregate score alone is not enough.

5. **Ask about retries.** If the runner retries failed cases, find out which attempt's grade, transcript and usage end up in the results. Confirm that the retry attempts are counted in the cost figures and not silently absorbed.

6. **Confirm that transcript and score match.** Both must originate in one model call. A runner that grades one sample and calls the model again for a transcript does not qualify.